**Tracing a declined request through a self-hosted server**

When a safety classifier declines a request in self-hosted Claude Managed Agents, the outcome follows from three questions.

*Which provider answers the model calls?* Server-side model fallback, in which another Claude model answers the declined request, exists only when `inference.provider` is `anthropic` (the Claude API). With `bedrock`, `vertex`, `foundry` or `gateway`, the turn ends with a refusal.

*Has fallback been turned off?* Setting `inference.model_fallback` to `false` and applying the change limits the server to the models that agents name. A declined request then ends the turn with a refusal on `anthropic` too.

*Does the agent pin a region?* An agent can fix where inference runs with `inference_geo` (`inferenceGeo` in Java and PHP, `InferenceGeo` in C# and Go). The server requests fallback by default for every agent except these. Region pinning is also exclusive to `anthropic`, and with other providers the server refuses requests that set the field.

On `anthropic` with fallback left on and no pinned region, a fallback model can write the reply. Anthropic selects that model, and it might be less capable than the agent's own. No event marks the substitution. Retrieve the session to see it: if a fallback model wrote the latest reply, its ID appears in place of the agent's model.

A move away from `anthropic` affects both settings. Remove `inference.model_fallback` first, since no other provider accepts it. Also verify that the new provider runs in the regions your agents pin, because existing agents will continue to run and show their region while the server ignores it with no warning.